**What guarantees the server connection gets closed in the Ruby MCP client if something raises?**

An `ensure` clause does. The Ruby client in the Model Context Protocol (MCP) "Build an MCP client" tutorial (docs version 2026-07-28) defines a `cleanup` method that closes the stdio transport, which is the connection to the MCP server. The safe-navigation operator `&.` skips the call when `@transport` is still nil.

```ruby
def cleanup
  @transport&.close
end
```

The main block wraps the session in `begin`...`rescue`...`ensure` (the API key check is omitted here):

```ruby
begin
  client.connect_to_server(ARGV[0])
  client.chat_loop
rescue => e
  puts "Error: #{e.message}"
  exit 1
ensure
  client.cleanup
end
```

The top-level `rescue` prints the error message and exits with status 1, and `client.cleanup` runs whether the session ended normally or with an error.